**Q: Need an end-to-end eval against my plugin's real MCP servers. Which flag?**

Claude Code's `claude plugin eval` has two, depending on whether you want to keep your mock files in play:

- `--allow-real-servers` starts the real process for every server you haven't mocked, while mocked tools continue answering from their files.
- `--mocks off` ignores `mocks/` altogether and starts every server the plugin declares.

```bash
claude plugin eval . --allow-real-servers
claude plugin eval . --mocks off
```

With either flag, the server processes run as you, outside the run's sandbox. Their tools also need an `--allow-tools` grant, unlike mocked tools, so add one to these commands. Put the target, such as `.`, before `--allow-tools`, because that option takes a list and would read the target as a value.